Finding the oldest vault on record means reading to the end of the results in Claude Managed Agents (beta), and with many records a single response does not hold them all. That follows from how the list operations for vaults and vault credentials behave: results arrive in pages, running from newest to oldest. The credential you added most recently, by contrast, shows up at the front of the first page.